Five or six agents ran in parallel during debugging, one dedicated to each domain, which let Alexis Chapellier benchmark at every step while working in Claude Code's multi-agent mode. Before that execution phase, he had prototyped in Claude Design, where he divided the app into four responsibilities (design, schematic ingestion, boardview, diagnostic agent) and wrote a spec followed by a plan for each. The app was Wrench Board, his second-place entry in the Built with Opus 4.7 hackathon.